**Permitted fallback model (Claude API refusals)**

A permitted fallback model is a model that is allowed to take over a request that a given Claude model declined. The set depends on the model that was originally requested. It governs two things: each entry in a `fallbacks` list, and any retry that redeems fallback credit by sending a credit token. Both must name a model from the requested model's permitted set. A retry that carries no token isn't bound by the set and may target any model.